Copying a list of fallback models onto a request for Claude Haiku 5.5 makes the Claude API reject it, since that model has no fallback models in the server-side fallback beta, the feature that reruns refusals on a different model. The same holds for any other model without them. The solution is to drop the field and retry from your own code. The 400 `invalid_request_error` reads:

```text
'{model}' does not support the `fallbacks` parameter.
```